**I'm debugging an agent run and want to know exactly what it wrote to memory. Can List Memory Versions on Amazon Bedrock narrow down to a session, or even one tool call?**

Yes. The beta endpoint for Managed Agents memory stores offers three query parameters for this:

- `session_id` returns only versions that an agent of that session wrote.
- `session_thread_id` returns only versions that the agent of that thread wrote.
- `tool_use_id` takes the ID of an `agent.tool_use` event and returns only the version that this tool call appended.

```
GET /anthropic/v1/memory_stores/{memory_store_id}/memory_versions?tool_use_id=sevt_011CZkZHLu7fYzm1hXNPeRjv
```

The `tool_use_id` filter finds a version only if the call appended one. A tool call that added no version has nothing to match.